**The EKS pod identity webhook covers only the AWS token**

The EKS pod identity webhook watches for the `eks.amazonaws.com/role-arn` annotation on a ServiceAccount and, on detecting it, automatically projects a token with `aud: sts.amazonaws.com`. This ServiceAccount triggers it:

```yaml
apiVersion: v1
kind: ServiceAccount
metadata:
  name: inference-worker
  namespace: inference
  annotations:
    eks.amazonaws.com/role-arn: arn:aws:iam::123456789012:role/inference-worker
```

The webhook does not create the token for Claude API Workload Identity Federation. That one, with the audience `https://api.anthropic.com`, must be added to the Pod spec.